Bolt.new integrates Claude into its browser-based development platform. In Anthropic's August 12, 2025 announcement of 1M token context, CEO and Co-founder Eric Simons said: "Claude Sonnet 4 remains our go-to model for code generation workflows, consistently outperforming other leading models in production." He added that with the 1M context window, developers could work on significantly larger projects while maintaining the high accuracy Bolt.new needs for real-world coding.